A team lead reviewing her group's agent service sees work repeated in three places. Follow-up requests make the agent read the same files again, runs that hit a cap start over from nothing, and every redeploy wipes the conversation.

All three are common reasons to resume a session by ID in the Claude Agent SDK. A session is the saved conversation history, and passing its ID to `resume` restores the agent's full context.

For a completed task, the agent acts on its earlier analysis without re-reading files. For a run that ended with `error_max_turns` or `error_max_budget_usd`, the service catches the error that a single-shot `query()` raises and resumes with a higher limit. For a process restart, an ID captured before shutdown brings the conversation back.

The syntax is `ClaudeAgentOptions(resume=session_id)` in Python and `options: { resume: sessionId }` in TypeScript, with the ID read from the result message's `session_id` field.